# Comparing three retry profiles for a Linux Zoom meeting bot

The Linux Meeting SDK bot guide in the partner-built Zoom plugin (anthropics/knowledge-work-plugins) shows three example configurations, each set through four environment variables. The table places them beside the defaults of the matching settings, `join_retry_attempts`, `join_retry_interval_ms`, `reconnect_max_attempts` and `reconnect_base_delay_ms`.

| Variable | Default | High-priority production (aggressive) | Cost-sensitive batch (conservative) | Development/testing (fail fast) |
|---|---|---|---|---|
| `BOT_JOIN_RETRY_ATTEMPTS` | 5 | 10 | 3 | 2 |
| `BOT_JOIN_RETRY_INTERVAL_MS` | 60000 | 30000 | 120000 | 10000 |
| `BOT_RECONNECT_MAX_ATTEMPTS` | 3 | 5 | 2 | 1 |
| `BOT_RECONNECT_BASE_DELAY_MS` | 2000 | 1000 | 5000 | 1000 |

The guide's recommended ranges are 3-10 join attempts, 30 seconds to 5 minutes between them, 2-5 reconnect attempts, and a reconnect base delay of 1 to 5 seconds. The production profile takes the top of both attempt ranges and the bottom of both timing ranges. The batch profile takes the lowest recommended attempt counts, a 2-minute join interval, and the longest recommended base delay. The development profile goes below the recommended ranges on join attempts, join interval and reconnect attempts, and only its 1-second base delay falls inside them.

The first two rows drive `joinMeetingWithRetry`, the join function in the guide's C++ example. It loops at most `join_retry_attempts` times. After a retriable error, or when the owner (the user on whose behalf the bot joins) is absent, it sleeps for `join_retry_interval_ms`, a constant interval that does not grow between attempts. It returns false on a non-retriable error or once the attempts are used up.